An agent built on the Claude API often has to test code, build it and record its progress. Running `pytest && coverage report` handles the tests, `npm install && npm run build` builds the project, and `git status && git add . && git commit -m "message"` performs the Git steps. When the agent works over a long stretch, Git is usable for checkpointing and recovering. Claude can request each of these commands through the bash tool, and the application executes them in a shell session it owns.